**Fields to parse when a memory comes back from Amazon Bedrock**

Code that reads a fetched memory (a text document in a memory store) will meet three identifiers, `id`, `memory_store_id`, and `memory_version_id`, and two timestamps, `created_at` and `updated_at`. It will also find `path`, `content`, `content_size_bytes`, `content_sha256`, and a `type` field whose value is `"memory"`. `content` is `null` if the response uses `view=basic`. These fields make up the example 200 response of Retrieve a Memory, a beta endpoint of the Claude API on Amazon Bedrock.